**Annotated listing: the live-tail loop for Managed Agents events in Java**

The loop below consumes a Managed Agents session's live stream after a reconnect. Here `stream` comes from `client.beta().sessions().events().streamStreaming(session.id())`, and `seenEventIds` is a `HashSet<String>` already holding the ids of past events. Iterating the stream directly requires Java SDK 3.3.0 or later.

```java
import com.anthropic.core.JsonValue;
import java.util.HashSet;
import java.util.Map;
import java.util.Optional;

for (var event : stream) {
    Optional<Map<String, JsonValue>> obj = event._json().orElseThrow().asObject();       // A
    if (!seenEventIds.add(obj.orElseThrow().get("id").asStringOrThrow())) continue;      // B
    if (event.isAgentMessage()) {                                                        // C
        event.asAgentMessage().content().forEach(block -> block.text().ifPresent(textBlock -> System.out.print(textBlock.text())));
    } else if (event.isSessionStatusIdle()) {                                            // D
        if (!event.asSessionStatusIdle().stopReason().isRequiresAction()) break;
    }
}
```

**Imports.** Four are needed: `JsonValue` from `com.anthropic.core`, plus `HashSet`, `Map` and `Optional` from `java.util`.

**Line A.** Events come in many variants, and the `id` field that they share is read from the raw `_json()` value. `asObject()` hands back that JSON as an optional map from field name to `JsonValue`.

**Line B.** The map lookup ends in `asStringOrThrow()`, which produces the id as a string. Passing it to `add` does two jobs. A new id is stored and processing continues, while an id that the set already contains makes `add` return false, so the event is skipped.

**Line C.** The agent's output arrives in agent message events. Their `content()` is a collection of blocks, each block's `text()` is optional, and the string to print comes from calling `.text()` on the text block inside.

**Line D.** An idle status ends the loop only for some stop reasons. With `requires_action` the session is waiting on the client, so streaming goes on. Every other stop reason triggers the `break`.